**Marketplace tiers and Claude Code telemetry**

Marketplace tiers in Claude Code are official, community and third-party; a marketplace is the catalog a plugin is fetched from. For an organization that exports Claude Code's OpenTelemetry events to its own backend, the tier determines which plugin names show up in the records. In the plugin loaded event, for instance, official-tier names are reported unchanged, while community and third-party names become the string `third-party` unless `OTEL_LOG_TOOL_DETAILS=1` is set.